**The score fell after a big prompt rewrite**

A sweeping rewrite goes into the prompt of a Claude-powered app, the eval runs, and the number drops. One question to ask is how much evidence stood behind the rewrite. If it came from a pattern in a lone failing case, the loop has made the most frequent score-lowering mistake in hill-climbing, overgeneralizing from one case. A behavior seen in many cases can justify a large change, while one seen once cannot.